**I've been scripting with Anthropic's `ant` CLI for a few weeks, and I think I've confirmed a real security hole in it. I was going to open a public GitHub issue on anthropics/anthropic-cli with the details. That's the right place, isn't it?**

The repository's security policy points somewhere else. SECURITY.md in anthropics/anthropic-cli says that Anthropic's security program is managed on HackerOne, and Anthropic asks that any validated vulnerability in this functionality be reported through the HackerOne submission form. The form is at this address:

https://hackerone.com/4f1f16ba-10d3-4d09-9ecc-c721aad90f24/embedded_submissions/new

The request covers validated vulnerabilities, so a flaw that you have confirmed in `ant`, the official CLI for the Claude Platform, is the kind of report Anthropic asks to receive through that form.